Someone building a Model Context Protocol (MCP) server for the Claude Managed Agents beta has to pick a transport, and the one to implement is streamable HTTP. That is what a connected server should support. An existing server limited to the SSE transport is not shut out: SSE is deprecated, but such servers continue to function because Managed Agents falls back automatically.